**Q: Is there a quick pre-submission list I can run through before Zoom's Marketplace security review?**

The Zoom Apps security guide in the partner-built Zoom plugin (`anthropics/knowledge-work-plugins`) has a ten-item checklist:

1. All OWASP headers are set on every response.
2. HTTPS is enforced, with no HTTP endpoints.
3. OAuth flows use PKCE (Proof Key for Code Exchange).
4. The `state` parameter is validated on OAuth callbacks.
5. Tokens are stored server-side, never in the frontend.
6. Token refresh is implemented, since tokens expire in 1 hour.
7. Cookies carry `SameSite=None; Secure`.
8. The Content Security Policy allows `frame-ancestors zoom.us *.zoom.us`.
9. No sensitive data is logged to the console in production.
10. All secrets come from environment variables, with no hardcoded credentials.